**An `<example>` tag in a skill description blocks the upload**

Wrapping sample requests in `<example>` tags inside a skill's description gets a plugin or version upload refused with `400`. The Plugins API for Claude Enterprise bars XML tags from both the `name` and the `description` in a `SKILL.md` file's YAML frontmatter. Leaving out either key, or writing YAML that is not valid, breaks the same rule. It holds for every skill, whether the skill sits under `skills/` or in a location the plugin manifest lists under its `skills` key.